Suppose a chat window has been appending fragments of an agent's reply, and the finished reply then arrives. What was shown so far lines up with the start of the finished text, though the ending may be missing if deltas were shed under load. Claude Managed Agents (beta) promises this for live previews: `event_delta` texts concatenated in arrival order under the key `(event_id, index)` form a prefix of `content[index].text` in the buffered `agent.message`. The promise is the prefix guarantee, and it never says that the preview equals the whole text.